**Handover forgotten by the very next call**

Turn two fell back to another Claude model, yet turn three was sent to the original one again. Check whether the requests were given somewhere to record which entry took over. With nothing supplied, the client-side refusal fallback middleware (beta) begins each call at the requested model. Six of the seven SDKs flag this with a single logged warning, and Go is the exception. The missing object is `BetaFallbackState`, which Ruby code passes as `request_options: {fallback_state: state}`.